If every admin should hear that spending has stopped requests on Claude Platform on AWS, selecting them by role won't work, since this platform offers no role-based recipients. Reliance on the AWS Marketplace sign-up address is also incomplete. It is emailed when the usage tier's monthly cap is reached, but not when the organization's self-set spend limit is. The list that receives both of those notices is the organization's **Email recipients** in the Claude Console.